**Avoiding sandbox and scaling work for a vulnerability-finding agent**

A team that builds its own vulnerability-finding agent on the Claude Agent SDK in Python has extra work once it targets a real repository: a sandboxed container if the agent is to run shell commands, and parallel `query()` calls to cover the entry points. A team that would rather not manage either can skip the build. The April 22, 2026 Claude Cookbook tutorial on vulnerability detection pointed to a hosted option in which Anthropic looks after sandboxing and scaling and the user supplies the repository. That option is Claude Code Security.